The **Zero Data Retention for Platforms** card in the Amazon Bedrock console starts a request for zero data retention (ZDR) for your end customers. Sign in to the AWS account you're setting up, open **Trusted access programs**, and do the following:

1. Click **Request access** on the card.
2. Click **Generate token**, copy the application token, and click **Continue to Anthropic**.
3. In the Anthropic Verification Portal that AWS opens, paste the token when asked and click **Continue**.

If the program or the **Request access** button isn't on the page, switch to the AWS CLI.